Someone who wants Claude connected directly to Upwork, whether to post a job, hire talent or look for work, can find that connection in the Claude marketplace on claude.com. The marketplace lists it as a plugin named Upwork. The three uses appear together in the listing's one-line tagline, "Post jobs, hire talent, or find work."